An admin inviting someone to a Claude Team or Enterprise plan may be asked to buy a seat partway through. That prompt appears when every seat of the chosen type is already assigned. A related situation is looking for a seat type and not finding it among the options: only types the plan currently owns are displayed. Both behaviors come from the seat type selector in the add-member flow.